**Why a hook may never fire over SSH in Claude Desktop**

A plugin can be present on the remote machine of an SSH session while its hooks do nothing there. The cause is how Claude Desktop copies plugins: the copy it places on the remote machine can lack the hooks, and a hook that was left out never runs in an SSH session. For instance, connecting from a Windows computer, or connecting to a Windows remote machine, makes Desktop drop them. When the missing hook is one that your organization depends on to block actions, an administrator should define it on the remote machine.